Over many sessions, an agent's memory store in Claude Managed Agents tends to fill with repeated entries, contradictions and outdated information, since each write the agent makes is a small, local addition. The feature that addresses this buildup is called a dream, available in research preview on the Claude API. Given the cluttered store and past session transcripts, it builds a fresh store that collapses the repeats, substitutes the most recent value for old or conflicting entries, and brings out new insights.